**`traceparent` in MCP requests**

`traceparent` is a `_meta` key that the Model Context Protocol (MCP) specification, revision 2026-07-28, reserves for OpenTelemetry trace context. A client places it in `params._meta`, the metadata object of a request, beside the `io.modelcontextprotocol/*` protocol fields. Unlike those fields it has no prefix, and its value must follow the W3C Trace Context format. This non-normative example sends it on a `tools/call` request:

```json
{
  "jsonrpc": "2.0",
  "id": 2,
  "method": "tools/call",
  "params": {
    "name": "get_weather",
    "arguments": {
      "location": "New York"
    },
    "_meta": {
      "io.modelcontextprotocol/protocolVersion": "2026-07-28",
      "io.modelcontextprotocol/clientInfo": {
        "name": "ExampleClient",
        "version": "1.0.0"
      },
      "io.modelcontextprotocol/clientCapabilities": {},
      "traceparent": "00-0af7651916cd43dd8448eb211c80319c-00f067aa0ba902b7-01"
    }
  }
}
```